File checks (beta) in Inference hooks let a Claude Enterprise organization's AI security server allow or refuse some uploads on claude.ai. When the verdict is in, the check keeps no copy of the file and no copy of the file frame, the payload about the file that went to the server. Its own records contain no file name, label or content. If the check refuses an upload, the upload isn't stored.